The `ant` install script, fetched with curl and piped to `sh`, both installs and updates Anthropic's Claude API CLI:

```bash
curl -fsSL https://platform.claude.com/install/ant.sh | sh
```

Repeating that command updates an installation that was made with curl. Ending it with `sh -s` plus a version number installs that exact version from the anthropics/anthropic-cli GitHub releases page:

```bash
curl -fsSL https://platform.claude.com/install/ant.sh | sh -s 2.24.0
```